**Q: A friend told me that if I hook Nansen up to Claude, I can actually see who's been buying and dumping a coin lately. Is that true?**

Yes. Following token flows is one of the capabilities that the Nansen plugin's Claude marketplace listing describes. The plugin shows who bought or sold a token recently. It also shows how four groups are moving that token: Smart Money, whales, exchanges and fresh wallets. A user could ask Claude who sold a given token recently and follow up by asking what whales and exchanges are doing with it. The plugin's tool list includes `token_who_bought_sold` and `token_recent_flows_summary`, and like its other data tools they are read-only and use Nansen API credits.